**Nightly tagging job: can I pay less if I don't need answers fast?**

*Beginner question. Our app has a live chat plus an overnight job that labels records with Claude. Nobody reads the labels until the following week.*

Send the overnight job through the Batch API. It charges 50% less for every token in a request, and cached tokens get the discount as well. The tradeoff is timing: results arrive at any point within 24 hours, which suits labels that sit unread for days.

Leave the chat on the interactive path, since a person is waiting for each reply. Apply that same test across the app: requests that no one is waiting on go to the Batch API, and the rest stay interactive.